Stopping to review is possible at any point in a modernization run, because every step is self-contained in Claude Code's Code Modernization plugin. Work opens with `modernize` at step 0 and `modernize-preflight` at step 1. Steps 2 and 3 are `modernize-assess` and `modernize-map`, followed by `modernize-extract-rules` at 4 and `modernize-review` at 4b. After `modernize-brief` at step 5 comes the build at step 6, using one of `uplift`, `transform` or `reimagine`. The path ends with `modernize-verify` as step 7 and `modernize-harden` as step 8.